Mei is uneasy about leaving an agent running in CI overnight. She pictures it looping without end, stalling on a question nobody is awake to answer, or editing files when it was only meant to write a report.

In the Claude Code GitHub Action, `anthropics/claude-code-action@v1`, all three concerns are handled through `claude_args`, a string of CLI arguments passed straight through to Claude Code. `--max-turns 5` puts a hard cap on the agent loop so it can't run forever:

```yaml
claude_args: "--max-turns 5 --model claude-sonnet-5"
```

The permission mode of an unattended job should not stop and ask, since no one is there to answer. Allowed tools should give the job exactly what it needs and nothing more, which for Mei's report means read-only:

```yaml
claude_args: |
  --allowedTools "mcp__github__list_commits,mcp__github__list_issues"
```